During design reviews at an architecture firm, one person sometimes presents a whole monitor and another shows only the drawing program. Mei, who builds the firm's internal review tool, also wants to lock presenting and to grey out the present button while a colleague has the floor.

`IZoomVideoSDKShareHelper` handles screen sharing in the Zoom Video SDK for Windows. The Windows API reference in the Zoom plugin for Claude says that `startShareScreen(monitorId)` shares a monitor, `startShareWindow(hwnd)` shares a window identified by its handle, and `stopShare()` stops sharing. `lockShare(lock)` locks sharing. Two checks return a `bool`: `isShareLocked()` says whether sharing is locked, and `isOtherSharing()` says whether someone else is sharing.

```cpp
IZoomVideoSDKShareHelper* share = sdk->getShareHelper();
bool locked = share->isShareLocked();
bool busy = share->isOtherSharing();
share->startShareWindow(hwnd);
share->stopShare();
```

Mei disables her button when either check returns true.